**Q: Can an MCP server hold a canned message that I just pick and send, or does it only expose tools?**

It can hold a canned message too. An MCP server can offer a saved message as a *prompt*. Both Claude Code and the Claude app list an MCP server's prompts in a menu, so you pick the one you want instead of typing the message out.

Take an MCP server that has tools for finding and booking meeting rooms. Its developers could also save their usual "find and book a room for the team meeting" request on the server as a prompt. In Claude Code, anyone on the team then chooses it from the list of commands, types the date, and sends the request.